**`CLAUDE_STREAM_IDLE_TIMEOUT_MS` and the first-response wait**

`CLAUDE_STREAM_IDLE_TIMEOUT_MS` is the variable to raise when Claude Code should wait longer for a first response. Version 2.1.347 (December 14, 2026) changed that wait on custom base URLs, gateways, Bedrock, Vertex and Foundry so that it ends at 5 minutes, where it had previously ended somewhere between 5 and 6 minutes.